**Where can I read complete channel server code?**

*I'm just starting on a chat bridge for Claude Code and learn best from real projects. Is there finished code somewhere that handles pairing and attachments?*

Look in the `external_plugins` directory of the `anthropics/claude-plugins-official` repository on GitHub:

```
https://github.com/anthropics/claude-plugins-official/tree/main/external_plugins
```

It holds working channel implementations with complete server code, covering pairing flows, file attachments, and reply tools (the tools Claude calls to send a message back over a two-way channel). A channel is an MCP server that runs on the same machine as Claude Code and pushes outside events into the session over stdio. The feature is in research preview, and if you're in a Team or Enterprise organization, channels must be explicitly enabled.